**How does paging work on `GET /v1/organizations/webhooks`? Page numbers, offsets, something else?**

It uses an ID as the cursor. Listing organization webhook endpoints through the Admin API (beta on the Claude API) returns up to 20 by default. Check `has_more` in the response: when it's `true`, take the response's `last_id` and pass it as `after_id` on the next request, and repeat until `has_more` is `false`.

You can also set `limit` to receive up to 100 per request. An organization can have at most 32 organization webhook endpoints, disabled ones included, so a `limit` of 100 returns the full set in a single call.